# Welcome to the Safety Case review rota

Our Claude workspaces use Enterprise Frontier Safeguards (EFS, beta) with a Google Cloud Storage bucket that we own. Anthropic Human Review is always off under EFS, which makes reviewing Safety Cases our job. This page covers your first day.

**Confirm that a workspace is ours to review.** In the Claude Console, open the Workspaces page and view the workspace's side panel. **Case review by** should read **My organization**. For a workspace that was just switched, allow up to 2 hours for Anthropic Human Review to turn off. If the field doesn't show that value, our Anthropic account team needs to hear about it before the workspace gets real traffic.

**Get your permissions.** The setup file used to connect the bucket grants reviewers nothing, so our cloud administrator adds access in Google Cloud IAM:

| Task | Access | Folders |
| --- | --- | --- |
| Review | List and read | `transcripts/`, `review-cases/`, `review-summaries/`, `review-notices/`, `review-responses/` |
| Respond | Create files | `review-responses/` |

Read access stops at those five folders, and create access stops at the last one.

**Find the files.** All of these folders sit inside a folder whose name is our Anthropic organization ID. A case and a response have these paths:

```
<organization ID>/review-cases/<id>.json
<organization ID>/review-responses/<case_id>.json
```

You read a case from the first location and answer it by creating a file in the second. Someone who can open cases but can't save a response should ask the administrator about create access on `review-responses/`.